A travel-planning chatbot built with the Anthropic PHP SDK runs in two environments. One provider can hand a declined Claude Fable 5.2 request to another model on its own servers, and the other cannot. The developer wants travelers to get a second attempt in both.

Each environment has its own tool. Where server-side support exists, the `fallbacks` parameter on the beta messages call, with beta header `server-side-fallback-2026-07-01`, does the job. For a provider without it, the SDK's `RefusalFallbackMiddleware` retries refused `->beta->messages` calls on a fallback model from the client side. It is passed to the client with that provider's model ID, and each conversation gets one `new BetaFallbackState()` as `requestOptions: ['fallbackState' => $state]`.

```php
requestOptions: ['middleware' => [new RefusalFallbackMiddleware([['model' => 'claude-opus-4-8']])]]
```

On `MantleClient` (Amazon Bedrock) and `Foundry\Client` (Microsoft Foundry), the developer writes the retry by hand.